**I assumed an `expect` inside a stub gets swallowed, since a stub that throws is skipped. So is it pointless to assert inside a stub in a Claude Code mod test?**

It isn't pointless. A stub is a function that you pass to `on` to answer a call or event in Claude Code's place. When an `expect` fails inside a stub or hook that you passed to `on` as a plain function, the test fails. The engine does skip that hook, but the failure output names it, with text such as `in the test's store.set hook`.

```typescript
on('store.set', ($, e) => {
  expect(e.key).toBe('count')
  return { value: undefined }
})
```

If the mod saves under a different key, this test fails and points at the `store.set` stub. The condition is that the function is a plain one rather than an async generator, which is the form that a `turn.step` stub takes.